Aiko develops a web-based chat client that connects to many Model Context Protocol (MCP) servers written by people she has never met. Several of those authors want to show their own charts and forms inside her client. She hesitates, because injecting a stranger's HTML and scripts into her page could let that code read her users' cookies or tamper with the interface.

MCP Apps are designed for this arrangement. An MCP App is an interactive HTML interface supplied by an MCP server, and it runs in a sandboxed iframe that the host, here Aiko's client, controls. From inside that frame the app can't access the parent page, steal cookies or escape its container. As a result, a host can safely render third-party apps without trusting the server author completely.